**Who creates the network when Claude apps gateway is deployed on AWS with Terraform**

A VPC and private subnets must already exist before Claude apps gateway is provisioned on AWS with Terraform, and they are supplied as input variables. The GCP example differs on this point, since it does create a network. What gets built on AWS is an ECS Fargate service behind an internal ALB, along with Secrets Manager secrets, a private-subnet RDS for PostgreSQL database, an ECR repository, IAM roles for task and execution, and security groups. That list matches walkthrough sections 1–7 (ECS track) and is the scope of `examples/gateway/aws/terraform` in anthropics/claude-code.